A brewery's operations page shows a count of "team channels using Claude," and the number is higher than expected. Some entries turn out to be four-person chats where brewers asked Claude about a schedule. The developer wants a filter for them.

Those chats are Slack group direct messages, and their Slack IDs have the same form as a channel's. In the Claude Tag API (beta, Claude Enterprise organizations only), Claude's use in one sets it up like a channel: it gets an ID, appears in lists, and can be read with the usual call, shown here in the Python SDK:

```python
client = anthropic.Anthropic()

channel = client.beta.organization.claude_tag.slack_channels.retrieve(
    "slch_011CZkZmRt4vNq8sHbYw2KdX"
)

print(channel.settings.enabled)
```

No field in the object marks it as a group direct message, so neither the ID nor the response supports a filter. The error message of a rejected change does identify one, and the page can record that when it occurs.